**Pruning plugin dependencies at project or local scope**

Run with no scope option, the Claude Code command that removes orphaned auto-installed plugin dependencies works at `user` scope. When the cleanup should target `project` or `local` scope instead, say so explicitly, because neither is the default. The option for this is `--scope`, shortened to `-s`, passed to `claude plugin prune` in your shell with one of those three scope names:

```bash
claude plugin prune -s local
```